**My Claude Code `MEMORY.md` is well under 200 lines, so it can't be getting truncated, right? The lines are pretty long, though.**

It can be. Line count stopped being the only limit in Claude Code 2.1.83 (March 25, 2026), which made the `MEMORY.md` memory index truncate at 25KB as well as at 200 lines. A file with few but very long lines can pass 25KB while staying below 200 lines, and the size limit then applies. Check the file's size along with its length, and keep it within both 25KB and 200 lines.